# How to add a reply tool to a Claude Code channel (TypeScript)

A channel is an MCP server that pushes events into a Claude Code session (research preview; Team and Enterprise organizations must enable channels explicitly). When the channel works as a chat bridge and not as a plain alert forwarder, Claude needs a way to answer. You provide it by exposing a standard MCP tool, called the reply tool. Three pieces are needed: a `tools: {}` capability, the tool handlers, and an `instructions` string. The steps use `@modelcontextprotocol/sdk`, with `mcp` as your `Server` instance.

**1. Declare the capability.** In the `Server` constructor, list `tools` next to the channel capability so Claude Code discovers the tool:

```ts
capabilities: {
  experimental: { 'claude/channel': {} },
  tools: {},
},
```

**2. Import the schemas** at the top of the file:

```ts
import { ListToolsRequestSchema, CallToolRequestSchema } from '@modelcontextprotocol/sdk/types.js'
```

**3. Describe the tool.** Claude queries this handler at startup to learn which tools the server offers:

```ts
mcp.setRequestHandler(ListToolsRequestSchema, async () => ({
  tools: [{
    name: 'reply',
    description: 'Send a message back over this channel',
    inputSchema: {
      type: 'object',
      properties: {
        chat_id: { type: 'string', description: 'The conversation to reply in' },
        text: { type: 'string', description: 'The message to send' },
      },
      required: ['chat_id', 'text'],
    },
  }],
}))
```

**4. Implement sending** in a second handler, registered with `CallToolRequestSchema`, which runs when Claude invokes the tool. Both handlers belong after the `Server` constructor and before `mcp.connect()`.

**5. Write the `instructions` string** in the `Server` constructor. It tells Claude when to call `reply` and how, including which attribute of the inbound `<channel>` tag to pass back.